`web_fetch_20260209`, like `web_search_20260209` and later versions of either tool, changes what code execution costs in a Claude API request. With one of them present, code execution in that request adds no charge beyond standard token costs. The waiver covers code that Claude runs directly as well as the code behind dynamic filtering, which trims web results before they reach the context window. Requests that include neither tool pay standard code execution pricing.